Two values are set when the Zoom plugin's "SDK Architecture Pattern" guide initializes the Zoom Video SDK on Windows. The domain is the wide string `L"https://zoom.us"`, assigned to the `domain` field. The memory mode for raw video data is `ZoomVideoSDKRawDataMemoryModeHeap`, assigned to `videoRawDataMemoryMode`. The guide then hands both to the root SDK object with `sdk->initialize(initParams)`. The `initParams` variable that holds them is of type `ZoomVideoSDKInitParams`.